Tailoring bar questions to one student requires knowing their jurisdiction, exam format, weak subjects and prep course. In Anthropic's claude-for-legal law-student plugin, those details live in the practice profile at `~/.claude/plugins/config/claude-for-legal/law-student/CLAUDE.md`. Today's scheduled subject and the subtopics that are still weak come from a second file, `study-plan.yaml`, kept in the same folder and read only when it is present. Loading these files is what the first two steps of the plugin's `bar-prep-questions` skill instruct Claude to do.